Two colleagues share a training afternoon and want one recording that serves both of them. One writes software agents that must keep working over long tasks; the other runs a defense team and is rethinking how its security work gets done. They would both prefer to watch a real system run.

"Long Running Agents: How Outtake built a cyber investigator on Claude" fits both. The webinar is available on demand on claude.com, so they can watch it at a time they choose. It includes a live demo of the Recon Agent, Outtake's investigator built on Claude. Its practical takeaways address two audiences: builders creating long-running agents, and defenders reimagining security workflows.

The speakers come from both companies. Outtake is represented by Alex Dhillon, CEO and Founder, and Jack Hayford, Experimental Engineer. Anthropic is represented by Jacob Richards of the GTM Team and Justin Young of Applied AI.